`run_one()` does not exist on `EnvironmentWorker`, the Anthropic SDK class for running workers in self-hosted Claude Managed Agents environments. Claiming work items from Anthropic's work queue happens through `.run()`, the always-on loop, or through the mid-level poller. The single-item method that the class does have, `.handle_item()`, is no substitute for claiming, because it services an item that was already claimed and does not poll.